**Worked example: a two-segment talking-avatar ad with the QuickDesign CLI**

A user asks Claude for a multi-segment ad in which a creator holds a product. The QuickDesign CLI skill, the `quickdesign` plugin in Anthropic's claude-plugins-community repository, sends UGC, talking-avatar, promo, explainer and multi-segment requests to `pipelines/ugc-video.md` and then `models/seedance-2.0-r2v.md`. Image edits of angle, state or multi-product composition go to `models/nano-banana-2.md` and then `references/multi-reference-pattern.md`. This job touches both routes.

Claude first composes a frame with Nano Banana 2, passing each photo as its own `--reference-image` and calling them `@Image1` and `@Image2` in the prompt.

```bash
quickdesign image generate --model nano-banana-2 \
  --reference-image ~/path/to/avatar.jpg \
  --reference-image ~/path/to/product.jpg \
  --aspect-ratio 9:16 --resolution 2K \
  -p "@Image1 holds a product matching @Image2 exactly. ..." \
  -o seg1.png --wait
```

Segment 1 is rendered alone on Seedance 2.0 R2V with native audio, and the skill has Claude stop for the user's approval of it. Its audio is then extracted and fed to every later segment so that the voice stays consistent; segments 2 to N run in parallel.

```bash
quickdesign video generate --provider seedance --reference-image seg1.png \
  --duration 12 --aspect-ratio 9:16 --resolution 1080p \
  -p '...' -o seg1.mp4 --wait
ffmpeg -y -i seg1.mp4 -vn -acodec libmp3lame -q:a 2 seg1-audio.mp3
quickdesign video generate --provider seedance \
  --reference-image seg2.png --reference-audio seg1-audio.mp3 \
  --duration 12 --aspect-ratio 9:16 --resolution 1080p \
  -p '...' -o seg2.mp4 --wait &
```

Finally, ffmpeg's concat demuxer joins the pieces from a text list. The step only muxes, so no quality is lost.

```bash
printf "file 'seg1.mp4'\nfile 'seg2.mp4'\n" > /tmp/concat.txt
ffmpeg -y -f concat -safe 0 -i /tmp/concat.txt -c copy final.mp4
```